**Q: Our lawyers live in Slack. How do we get the weekly Launch Radar memo posted there?**

By default, Launch Radar, the Managed Agent template in anthropics/claude-for-legal, writes its memo to `./out/`. There are two ways to post to Slack, either in place of that default or in addition to it. The first is to add a Slack MCP to the cookbook and update `memo-writer`, the worker that produces the memo, so that it posts after writing. The second is to have your orchestration layer pick up `./out/launch-radar-<date>.md` and forward it, a pattern that keeps delivery out of the agent for easier testing. The README leaves the choice to whichever option fits your operations.